**Q: I've written application tests for years, but I've just inherited our infrastructure. What does the testing-strategy skill in Anthropic's Engineering plugin suggest testing it with?**

For infrastructure, the testing-strategy skill recommends smoke tests, chaos engineering and load tests. A smoke test is a quick check that the basics of a system work. Chaos engineering is the practice of introducing failures on purpose to see how a system copes. A load test measures behavior under heavy demand.

This list differs from what the same skill gives for application code. API endpoints, for example, get unit, integration and contract tests. Infrastructure is one of four component types in the skill, alongside API endpoints, data pipelines and frontend.